The `resources` field of a Claude Managed Agents session on Amazon Bedrock (beta) lists the resources of the session's sandbox. Its entries can be of type `memory_store`, `s3_mount`, `s3_object` or `sandbox_path`. They cannot be changed after the session is created, so the `resources` array sent to `POST /anthropic/v1/sessions` has to contain every resource that the session needs.